Public scores for a newly released model reveal little about how it will handle one scientist's particular tasks, and releases are frequent. A repeatable test made from your own tasks answers the question within minutes each time a model appears. Building that personal benchmark is what Claude Academy's beta course AI Fluency for Scientists recommends under the title "Set benchmarks for the progress that matters to you."